A technical writer keeps an internal list of Model Context Protocol (MCP) design proposals that her team follows. Some are finished, one was replaced by a newer idea, and one author simply gave up, and she wants to know what each ending is called and who records it.

MCP's Specification Enhancement Proposal (SEP) process has a `Status` value for each case. `final` means all artifacts are complete and the pull request is merged, and the sponsor (the person acting for the sponsoring group) sets it. `superseded` means a newer SEP replaced this one, and the sponsor sets that too. `withdrawn` means the author withdrew the proposal, and it is the one of these three that either the author or the sponsor can set.